# Okta single sign-on for Claude: who can set it up and what they need

Claude can use Okta as its identity provider for single sign-on (SSO), so that people reach Claude by signing in through Okta. The integration applies to three kinds of organization: Team plans, Enterprise plans, and Console organizations. A Console organization qualifies only if it has a parent organization.

Three things must be in place before configuration begins. The first is the right Claude role. On Team and Enterprise plans, that role is Owner or Primary Owner, and in a Console organization it is Admin. The second is administrator access to Okta. The third is a domain that has already been verified in Claude's Identity and access settings.

Several values have to be copied from Claude into Okta: the ACS URL, the Entity ID, and the SCIM credentials. All of them are provided by the WorkOS setup flow, which is the SSO setup flow inside the Identity and access settings. Its address depends on the kind of organization:

| Organization | Identity and access settings |
|---|---|
| Team and Enterprise plans | claude.ai/admin-settings/identity |
| Console organizations | platform.claude.com/settings/identity |

The admin starts the flow at that address and leaves it open next to the Okta Admin console while working through the setup.

The plan also determines how users are provisioned, meaning how they get created in the Claude organization. SCIM provisioning, in which Okta creates assigned people in Claude automatically, is limited to Enterprise plans and eligible Console organizations. An admin on a Team plan skips the SCIM step and can use just-in-time (JIT) provisioning instead, which provisions a person at their first SSO login.